A bookkeeper who handles the bills for a small landscaping firm is considering letting Claude help with them. Before she does, she wants to know which mistakes the setup is meant to avoid.

One place to look is the ap-processor skill, part of Anthropic's Small Business plugin in the `anthropics/knowledge-work-plugins` GitHub repository. AP means accounts payable, the bills a business owes. The skill's reference file, `small-business/skills/ap-processor/reference/gotchas.md`, lists the failure modes that pay a bill twice, pay the wrong one, or quietly wreck the books, and says each has a dollar value attached.

There are eight: illegible totals, duplicate invoices, mistaking approval to code for approval to pay, auto-paid recurring bills, evenly split job costs, card charges staged as payables, silently dropped bills, and vendor records made from bad name reads. Every entry explains why it matters and pairs a bad example with a good one.